Auto is the model picker option for the model router in unified Claude, a beta feature for Enterprise plan organizations. After Auto picks a model for a new chat, the chat stays on that model in order to preserve the prompt cache. The model can still change during the conversation if the member switches models.